An aquarium's volunteer coordinator has two spare laptops and wants one of them to draft shift reminder emails with Claude. The first runs Python 3.9 and the second runs Python 3.12. She needs to pick a machine before installing anything.

The second laptop is the one to use. The Anthropic Python SDK, the library for calling the Claude API from Python, requires Python 3.10 or later. Version 3.12 clears that floor, while 3.9 falls below it, so the first laptop would need a newer interpreter before it could run the SDK.

On the Python 3.12 machine, the base package takes one command:

```bash
pip install anthropic
```

Her email script can then begin with `from anthropic import Anthropic`.